A security lead at a large software company has been asked to approve an AI assistant for every employee, and she wants to know how a peer organization kept its usual oversight in place. Anthropic's customer story about Smartsheet, a work management platform that deployed Claude across three surfaces in early 2026, records one answer. Smartsheet's Chief Information & Security Officer, Ravi Soin, said the deciding question was whether the company could govern AI the way it governs everything else. The method was to send Claude traffic through Amazon Bedrock. In Soin's words: "Routing through Amazon Bedrock meant Claude inherited our existing controls: auditability, data residency, and the access policy as code our enterprise customers already rely on." He said this made the company-wide rollout something Smartsheet could stand behind. The account is Soin's own description of Smartsheet's setup.